Key `acf4766b` is the `ml_dsa_65` key of the Access Transparency log (beta, Compliance API). It signs alongside the ECDSA key `1dff5fe4` from 2027-02-05. A checkpoint, the log's signed commitment to its entries, has two signatures when served from February 5, 2027: one ECDSA and one ML-DSA-65. Earlier checkpoints have the ECDSA signature alone. The `log_keys` array of `GET /v1/compliance/transparency_log/keys` lists the ML-DSA-65 key once it begins signing. Its SHA-256 fingerprint is:

```text
acf4766bb0f726acbfadbd97c1234eaafdc2ff8442dbc7e56f4b8ac8528d336a
```